The bug tracker for Leila's customer support bot has four open complaints. Claude sometimes picks the wrong function. The order service refuses some of Claude's calls. The loading spinner sits frozen. Input tokens climb with every function result.

These four symptoms are typical of what appears after basic tool use with the Messages API starts working. The Claude Academy course "Tool use with the Messages API" targets them, taking one problem at a time across eight main lessons so that learners leave knowing which fix matches which problem. Its techniques include tool descriptions, strict tool use, parallel tool use, streaming, prompt caching, and programmatic tool calling. Leila writes no code on the course page; she applies each fix to her own tools afterwards.